# Opt in or on by default: web search in the Messages API and in Managed Agents

Claude's web search tool supplies current web content with cited sources, and it is available on every model. Two Claude Platform APIs expose it, and they start from opposite defaults.

The Messages API leaves web search out until a request asks for it. A request gains the ability to search by listing a `web_search` tool in `tools`, and that tool holds the settings: `max_uses`, which caps the number of searches, the domain lists, and `user_location`.

Managed Agents bundles web search into the agent toolset. Adding the toolset is enough, because search is then on by default. Domain lists and `user_location` belong on the toolset's `web_search` entry. Three settings are unavailable for web search there: `max_uses`, `citations` and `cache_control`.

The choice between the two depends partly on the platform:

| Platform | APIs listed for web search |
| --- | --- |
| Claude API | Messages API, Managed Agents |
| Claude Platform on AWS | Messages API, Managed Agents |
| Claude Models on Google Cloud (Anthropic managed) | Messages API, Managed Agents |
| Claude Models on Google Cloud (Google managed) | Messages API |
| Microsoft Foundry (hosted on Azure) | Messages API |
| Microsoft Foundry (hosted on Anthropic) | Messages API |

The tool's data handling terms name one applicable endpoint, `/v1/messages` with a `web_search` tool. Those requests are eligible for HIPAA and for zero data retention (ZDR), where restrictions apply to Covered Models. Versions `web_search_20260209` and later fall outside Legacy ZDR, EFS ZDR and HIPAA readiness by default. The cause is dynamic filtering, in which Claude runs code to filter search results before they enter its context window.